**What's the default retention for Claude Tag transcripts in the Compliance API? I can't find a number.**

You can't find one because none is defined. Anthropic's Compliance API classifies transcripts from Claude Tag, along with those from Cowork in the cloud, as remote session transcripts, and that category has no default retention period.

Local session transcripts work differently. Those come from sessions on users' machines, in apps such as Cowork and Claude Code, and are stored for 6 years by default. Cowork can therefore produce either type depending on where the session runs, and the local default shouldn't be assumed for a cloud session or for Claude Tag.